Selling 11,000 units at $48 against a budget of 10,000 units at $50 yields a $28,000 favorable revenue variance. The volume effect, (Actual Volume - Budget Volume) x Budget Price, is +1,000 x $50 = +$50,000. The price effect, (Actual Price - Budget Price) x Actual Volume, is -$2 x 11,000 = -$22,000. This method works for revenue, cost of goods and any Price x Volume metric. It is called price/volume decomposition, and the variance-analysis skill in Anthropic's finance plugin ranks it as the most fundamental way to decompose a variance.